Anthropic's brand-guidelines skill, in the GitHub repository anthropics/skills, lists two behaviors under "Text Styling" beyond its choice of fonts (Poppins for headings, Lora for body text). The first is what it calls "Smart color selection based on background": text color is picked according to the background behind it. The second is that the skill preserves the text hierarchy and formatting already present in the artifact.